Device pixel ratio is the number of image pixels per logical screen coordinate along each axis, and on macOS Retina displays it is 2. A screenshot taken there has twice the resolution of the coordinate system that clicks use. Because the Claude API computer use tool returns positions in the pixel space of the screenshot, an integration must close that gap. It can downscale the screenshot by 2x before sending it to Claude, or it can halve the returned coordinates before issuing the click. Either method is sufficient.